Dr. Anand is the Primary Owner of a hospital network's HIPAA-ready Claude Enterprise plan. Staff already run Claude Cowork tasks, and he assumed the signed Business Associate Agreement (BAA) extended to them simply because the tool opens and works.

Availability and coverage are different things here. On a HIPAA-ready Enterprise plan, Cowork is available without the HIPAA configuration, but those sessions are not covered under the BAA. Coverage begins after the Primary Owner applies the HIPAA configuration to Claude Code (local mode) and Cowork (local mode). From then on, the BAA covers Cowork sessions in Claude Desktop.

Dr. Anand has to plan around one trade-off. With that configuration applied, Cowork in the cloud, meaning sessions that run on Anthropic's infrastructure, isn't available. He should tell staff to expect Cowork in Claude Desktop on their own computers.